An engineering manager at a travel company asks on Monday which background reorganization jobs her team has started, whether the latest one finished and how many tokens it used.

The jobs are dreams in the Claude API beta. A dream is an asynchronous job that uses past sessions to produce a reorganized version of a memory store. Two GET requests answer her questions:

```
GET /v1/dreams
GET /v1/dreams/{dream_id}
```

List Dreams, the first request, lists the dreams in the workspace, newest first, so the most recent job leads the results. Get a Dream, the second request, fetches one dream by its ID. It lets the team check three things: the dream's status, its output memory store and its token usage. The list shows her what exists, and the single lookup gives the details of the job she cares about.